**The `selection:clear` keybinding action in Claude Code**

`selection:clear` is a keybinding action, meaning an action that a key can be bound to. Claude Code added it in version 2.1.234, released on August 17, 2026. A key bound to `selection:clear` clears an in-app text selection. The action also works in the agents view of Claude Code.